Users of an email-drafting browser extension occasionally get no draft because Claude declined the request. The extension shows a generic "try later" banner, and the developer wants a better path than a dead end.

A declined request is identified in the Claude Messages API by `stop_reason: "refusal"`. The `stop_reason` field is part of every successful response and explains why Claude stopped, so a refusal shows up there and not as a processing error. The recommended handling has two steps: read the response's `stop_details` field, then retry the request on a fallback model, meaning another model than the one that declined.

```python
if response.stop_reason == "refusal":
    print(response.stop_details)
    # Retry the request on a fallback model
```

This Python branch suits ordinary requests. When a request enables Resumable Messages, a beta that lets one turn span several requests, `refusal` is handled by the Resumable Messages steps instead.